Version 3.11 and later of the Zoom Web Meeting SDK, written as v3.11+, is the baseline for the guidance on embedding Zoom meetings in web apps that the partner-built Zoom plugin for Claude provides. That figure appears as the "Documentation Version" in the plugin's `zoom-meeting-sdk-web` skill, found in Anthropic's knowledge-work-plugins repository on GitHub.